A localization workbench lets Claude save glossary entries, so its developer models the source-to-target word pairs as a `Map` field on a Java class. Registering that class fails with an `IllegalArgumentException` while the request is still being assembled.

```java
static class SaveGlossary {
    public Map<String, String> terms;
}

// throws IllegalArgumentException
MessageCreateParams.builder().addTool(SaveGlossary.class);
```

The exception is raised by the Anthropic Java SDK itself. On the builder of the beta `MessageCreateParams` class, `addTool()` derives a JSON schema (the description of the tool's parameters) from the class and checks that schema by default. Anything the check doesn't allow is thrown back immediately, and a `Map` field is one such thing. A schema that uses `minimum` fails the same way.

The developer can reshape the class to avoid the `Map`, or call `addTool(SaveGlossary.class, JsonSchemaLocalValidation.NO)`, which hands the check for this one tool to the Claude API.